An online plant shop's support bot handles order questions through a workaround. The prompt asks Claude to print a special phrase followed by the order number, and a regular expression in the Python backend fishes it out.

A client-side tool definition in the Claude API replaces that trick by declaring the action and its arguments. The definition is an object with three keys: `name`, `description` and `input_schema`. Inside `input_schema`, `"type"` is `"object"`, `properties` maps each parameter to its own `type` and `description`, and `required` lists parameter names.

```python
TOOLS = [
    {
        "name": "get_order_status",
        "description": "Look up the shipping status of an order.",
        "input_schema": {
            "type": "object",
            "properties": {
                "order_number": {
                    "type": "string",
                    "description": "The customer's order number.",
                },
            },
            "required": ["order_number"],
        },
    }
]
```

The shop passes this list as `tools=TOOLS` in `messages.create`, and its own code performs the lookup when Claude requests it.